Someone with a dataset they have been meaning to look at needs to supply only one thing to get a first chart from Claude: the data as a CSV upload. The file itself is the context, and nothing else is required, although the wording of the prompt shapes what comes back. The place to do this in-conversation data charting is the Claude app at claude.ai, on either web or desktop.